A cloud session in Claude Code starts on a new virtual machine that holds a copy of your code. It is not your own computer, so a command line tool (CLI) that you installed and signed in locally can be missing there or signed out. Check this before choosing a CLI as the way Claude reaches your system.